Two directories sit side by side on a veterinary clinic chain's server, one per release, and the admin restoring its appointment agents needs everything off except PostgreSQL. Which directory does each command run in? On self-hosted Claude Managed Agents with Docker Compose, the order is fixed:

1. Run `unset CMA_SANDBOX_WORKSPACE_KEEP`. A value left in the terminal can turn idle cleanup back on.
2. Run `docker compose down` in the Compose directory where the stack was last started. After a failed redeploy, that is the old directory.
3. Change to the old Compose directory and remain there for the rest of the restore.
4. Run `docker compose up -d --wait postgres` to start the database.

The clinic's stack last started from the new release's directory, so the admin runs `docker compose down` there before moving over. All four steps happen in the terminal prepared for the restore.